**Q: My PDF seems to be corrupted. Anything I can try from the terminal?**

The pdf skill's REFERENCE.md in Anthropic's anthropics/skills repository lists two commands for the qpdf command-line tool as an attempt to repair corrupted PDF structure: `qpdf --check`, which takes the input file, and `qpdf --fix-qdf`, which takes a damaged file and an output name. It frames these as an attempt at repair. For debugging, it adds a third command, `--show-all-pages`, which it describes as showing detailed PDF structure, with the output redirected into a text file named `structure.txt`.

```bash
# Attempt to repair corrupted PDF structure
qpdf --check input.pdf
qpdf --fix-qdf damaged.pdf repaired.pdf

# Show detailed PDF structure for debugging
qpdf --show-all-pages input.pdf > structure.txt
```